**What's the most common reason Claude's boxes don't line up?**

*A teammate insists that any image below the maximum edge length goes through untouched. Before I debug further, is that right?*

It's wrong, and that oversight is the most frequent cause of misaligned coordinates. Claude also enforces a visual token budget, with cost computed as `⌈width / 28⌉ × ⌈height / 28⌉`, and this can force a resize even when both sides are within the edge limit.

Take an A4 page scanned at 130 DPI, which is 1075×1520 px. Neither side reaches 1,568 px, yet the cost is 39 × 55 = 2,145 tokens against a standard-tier budget of 1,568. A standard-tier model therefore works on a 924×1307 version, and its coordinates refer to that smaller image.